**Task test configs for the MCP Inspector**

`test-servers/configs/tasks-legacy-http.json` and `test-servers/configs/tasks-modern-http.json` configure the MCP Inspector's composable test servers to reproduce tasks. The first targets the legacy protocol era (before MCP revision 2026-07-28) and the second the modern era (as of that revision). Two tools, `modern_task` and `modern_input_task`, come with the modern config. After building the test servers, run from the Inspector repo root:

```bash
node test-servers/build/server-composable.js --config test-servers/configs/tasks-modern-http.json
```

Add the printed URL in the Inspector and set the matching Protocol Era.